The Deel plugin for Claude includes tools for visas and compliance documents. Its Claude marketplace listing shows these three:

- `check_visa_requirement`
- `download_employee_compliance_document_template`
- `download_submitted_compliance_document`

One is named for checking a visa requirement. The other two are downloads, the first for an employee compliance document template and the second for a compliance document that has been submitted. The plugin works by connecting Claude to a user's Deel account.